**We capped usage credits at $10,000 for our whole Claude Enterprise org. That cap will still only cover usage credits once we move from Standard/Premium to the new seat, right?**

The $10,000 figure survives the migration to Claude Enterprise seats, but its scope widens. Afterward, the org-level spend limit counts all consumption in the organization, where previously it counted usage credits alone. For that reason, consider raising it before the migration, particularly if it was set low.

Take care with this number, because reaching the org-level limit cuts off access for every user. It works as the hard ceiling of your spend controls. You can change it in Organization settings → Usage.